Listing preservation records takes the same Activity Feed request that lists human access records under Access Transparency on Claude Platform. You send a query to the Compliance API with your Compliance Access Key in the `x-api-key` header and `anthropic-version: 2026-10-21`, then narrow the results by activity type:

```bash
curl --fail-with-body -sS -G \
  "https://api.anthropic.com/v1/compliance/activities" \
  --data-urlencode "activity_types[]=cmek_preserve" \
  --data-urlencode "limit=50" \
  -H "x-api-key: $ANTHROPIC_COMPLIANCE_ACCESS_KEY" \
  -H "anthropic-version: 2026-10-21"
```

Where an access query filters on `anthropic_access`, a query for content that Anthropic preserved beyond standard retention filters on `cmek_preserve`.